**Decision guide: web access and approvals for a Claude Managed Agents agent (Java SDK)**

Two choices come up when you define an agent's tools: whether it can reach the web, and how paused tool calls get answered.

*Does the job, as described, need the web?* The agent toolset includes `web_fetch` and `web_search`, each with an `enabled` setting. Set it to true only if the stated task calls for web access. A job described as reading current public web pages qualifies. A general-purpose assistant or an open-ended job does not, so both tools remain disabled. If you are setting the agent up for someone else, tell that person how to switch the tools on. In Java, the off state is written on the `BetaManagedAgentsAgentToolset20260401Params` builder:

```java
.addConfig(BetaManagedAgentsWebFetchToolConfigParams.builder().enabled(false).build())
.addConfig(BetaManagedAgentsWebSearchToolConfigParams.builder().enabled(false).build())
```

*Who answers a paused call?* With the `auto` permission policy, available from Java SDK 2.63.0 onward, a tool call can stop and wait for your approval. The reply comes from your application, specifically from the event loop that streams the session's events. An application that chooses `auto` needs that loop to handle approvals.

*Is a person watching the run?* If someone is present, the loop can relay that person's decision. If the run is unattended, as with a job left running overnight, the loop should respond with `deny`.

*Can the loop simply approve everything?* No. Replying `allow` to every paused call is never the right approach, whether or not the run has an observer.